More room for medium- and long-term architectural work on system reliability was one engineer's reported result of putting Claude Tag on call for CI/CD failures at Anthropic. Claude had taken over the tedious tasks, the interruptions outside working hours and the communication around incidents. The same engineer held that agentic continuous integration is the only way to keep pace with agentic coding. Both claims were made in August 2026 by Sachin Malhotra, who built the on-call agent.